An agent that uses tools often makes several API calls before Claude finishes, and you may want to handle each response piece by piece as it arrives. The natural structure is a nested loop. An outer loop advances turn by turn and hands you one stream per call to the API, while an inner loop reads the events from that stream. This incremental processing is what you get by turning on streaming in the Claude SDK tool runner, a beta feature that automates the agentic loop of tool calls and tool results.